**.NET requirement of the Anthropic SDK for C#**

The Anthropic SDK for C# requires .NET Standard 2.0 or later. This is the stated requirement for using the library, which provides C# applications with access to the Claude API. The official SDK ships as the NuGet package `Anthropic` in versions 10 and above, and it is installed with `dotnet add package Anthropic`.